**Newsletter drafts should read as paragraphs**

*I generate newsletter intros through the Claude API, and my system prompt says "Do not use markdown in your response". A colleague called that the weak way to ask. What's the stronger one?*

Your colleague is pointing at a real technique: describing the result you want steers Claude's format more effectively than banning what you don't want. Swap the prohibition for a positive description:

```text
Your response should be composed of smoothly flowing prose paragraphs.
```

A second option is an XML format indicator, a tag whose name describes the format and which Claude is asked to fill:

```text
Write the prose sections of your response in <smoothly_flowing_prose_paragraphs> tags.
```

Either one tells Claude what the newsletter text should look like, which your current line leaves unsaid.